Lucas, a podcast editor, moved to another city months ago. Reading the latest invoice for his Claude Max plan, bought on the web, he wonders which location the tax line is based on. His card details in Claude still carry his old address.

On a Claude Pro, Max, or Ultra invoice, tax is calculated from the billing address, and the billing address is taken from the address of the payment method. As long as Lucas's payment method shows his former home, that is the address used for tax.

To have his current address used, he updates his payment method and billing details in Settings > Billing (claude.ai/settings/billing). The change applies to future invoices only. Anthropic can't edit or reissue an invoice once it has been issued, so the ones Lucas already holds stay as they are.